**My type switch has one case. Is that too few?**

*I handle `anthropic.BashCodeExecutionToolResultBlock` and nothing else. Should there be more?*

Yes. A Claude code execution response in the Anthropic Go SDK can carry either of two result types, so cover both, and add a third case to see the call itself:

```go
for _, block := range response.Content {
    switch b := block.AsAny().(type) {
    case anthropic.ServerToolUseBlock:
        fmt.Println("tool:", b.Name, "input:", b.JSON.Input.Raw())
    case anthropic.BashCodeExecutionToolResultBlock:
        fmt.Println("bash result type:", b.Content.Type)
    case anthropic.CodeExecutionToolResultBlock:
        fmt.Println("code result type:", b.Content.Type)
    }
}
```

`CodeExecutionTool20260521Param` returns the bash block. The `CodeExecutionToolResultBlock` can arrive instead when another tool in the request lists code execution in its `AllowedCallers`, as `web_search_20260209` and later do by default. `ServerToolUseBlock` exposes the server tool's name and raw JSON input.